When a user already has one patent in hand and wants a semantic search tied to it, that patent can serve as an optional reference to anchor the query. When the need is instead for a specific patent's full claims and bibliographic data, a lookup supplies them. These are two of the read-only capabilities of the Patlytics connector in the Claude marketplace.